**Who should fetch the token**

Suppose a service issues a token in return for a secret. If code in a Claude Managed Agents (beta) sandbox makes that request with a stored secret, the secret is hidden behind a placeholder but the returned token arrives with no redaction. Have your own application make the request instead. It then saves the resulting token in the vault, the Managed Agents store for secrets.